How much of its category's revenue a row accounts for is given by `revenue / SUM(revenue) OVER (PARTITION BY category)`, where the denominator sums only rows of the same category. Dropping the partition changes the question to the share of all revenue: `revenue / SUM(revenue) OVER ()`. The results are aliased `pct_of_category` and `pct_of_total`. Both expressions use a sum computed as a window function, and both come from the `sql-queries` skill in the data plugin that Anthropic publishes in its knowledge-work-plugins GitHub repository.